A command-line utility at a film post-production house should print two groups of add-on packages available to Claude: the ones Anthropic supplies and the ones the studio uploaded. Its author has been searching for two different endpoints, one per group.

A single endpoint serves both. The packages are Agent Skills, organized folders of instructions, scripts, and resources, and the Claude API's List Skills endpoint returns Skills from both sources, Anthropic's pre-built ones and the workspace's custom ones. To narrow the results by origin, the utility passes the `source` parameter as a filter. The IDs look different in the two groups: Anthropic Skills have short names such as `pptx` or `docx`, while custom Skills have generated IDs such as `skill_01AbCdEfGhIjKlMnOpQrStUv`. Either kind of ID is what later goes into `skill_id` in a Messages API request's `container` parameter.